A warehouse dashboard lets managers ask Claude which items to reorder. The replies ignore this morning's stock counts, which the app never sends. The developer assumes that letting Claude reason longer before it replies will close the gap.

It will not. Thinking on Claude Platform lets Claude work through a problem before it answers, but thinking doesn't add facts. Claude still works from three things: the prompt, tool results, and its training. This morning's counts are in none of them, so no amount of reasoning can produce them.

The fix is to deliver the data through one of those channels, either by placing the counts in the prompt or by returning them as a tool result. With the numbers available, thinking has something to work on: Claude can test approaches to the reorder question and check results before it writes a recommendation.